**`act.sub` prefixes: `user:` and `agent:`**

`act.sub` is the subject claim for the session creator in the session JWT of a Claude Code self-hosted environment (public beta, Team and Enterprise plans). A human creator's value begins with `user:`. Sessions created by an organization service identity, such as bot and agent sessions, carry `agent:` instead. A wrapper script using the filter below therefore refuses them:

```bash
jq -re '.act.sub // "" | select(startswith("user:"))'
```

An environment that serves such sessions needs an explicit decision on whether its wrapper falls back to a default credential for them or exits.